"What exactly are we downloading, and does Docker check it for us?" A new engineer at a surf forecasting service raises this while reviewing an update to the link between Claude and its buoy data.

A release of the MCP tunnel for Claude Enterprise has three signed artifacts, all under `us-docker.pkg.dev/anthropic-public-registry`:

* `charts/tunnel`, the Helm chart
* `images/tunnel-gateway`, the proxy image
* `images/tunnel-client`, the client image

Anthropic's release workflow signs each of them. The answer to the second question is no: Docker, Helm and Argo CD don't check these signatures, so a successful pull says nothing about them. The operator checks them before each install or upgrade, using cosign 3 or later with the chart version and three digests taken from the MCP tunnel releases page.